**Q: My repo has no CLAUDE.md yet, so I can't use the Code Review Plugin until I write one, correct?**

That's mistaken, since CLAUDE.md files are optional. Anthropic's Code Review Plugin has two firm requirements: a Git repository with GitHub integration, and the GitHub CLI (`gh`) installed and authenticated. CLAUDE.md files, which hold a repository's guidelines, are recommended because the `/code-review` command uses them for guideline checking: two of its 4 agents audit pull request changes for CLAUDE.md compliance. The other two agents scan the changes for obvious bugs and analyze git blame and history.